**The `NOTES` column and `error` field for refused Bash grants**

In Claude Code's `claude plugin eval`, the summary table's `NOTES` column holds a run's full error text, and under `--json` the run's `error` field holds it. Both matter when Bash was granted, for example with `--allow-tools Bash`, and runs are still refused, because the per-run progress line cuts the message short. The complete text separates two cases. An error naming a managed setting means shell grants are being refused on a managed machine. An error naming no managed setting belongs to the case where shell grants need a sandbox.